The Anthropic Computer Use Demo supports every dated version of the Anthropic-defined computer use tools. A developer picks the version in the sidebar of the demo's streamlit app. By default, the sidebar is set to the tool version that matches the selected model. The available versions include the earlier `computer_use_*` entries and the most recent shape, `computer_toolset_20260801`.